**One helper script for several managed MCP servers in Claude Desktop**

*Q: We run Claude Desktop as a third-party deployment, and I keep a near-identical header helper script for each managed MCP server. Can't I reuse one?*

Yes. Claude Desktop v3.6556.1 (2026-10-22) added two keys to `managedMcpServers` entries for third-party deployments: `headersHelperArgs` and `envHelperArgs`. They supply arguments to that entry's `headersHelper` or `envHelper`, so several servers can point at the same script and each pass it different arguments.

That release also changed the approval prompt for `managedMcpServers` delivered by a bootstrap server. For a remote connector with a helper script, the prompt began showing where the helper's output is sent and asking again when that address changes. People who had already approved such a connector were asked once more after updating.